**The shape of a Security posture response**

The Compliance API's Security posture results endpoint answers with one JSON object that describes most of an organization's security controls as they stand at request time. Five fields sit at the top level. `type` always holds `security_posture`. `organization_id` is the organization's UUID. `evaluated_at` is the RFC 3339 UTC time at which every control was evaluated. `comments_status` says whether attestation comments were read, with `not_enabled` as one possible value. `controls` is an array of control objects, and it always has at least one element.

```json
{
  "type": "security_posture",
  "organization_id": "91012d09-e48b-438e-a489-1bebfd8fa6f9",
  "evaluated_at": "2027-02-09T09:00:02.417305Z",
  "comments_status": "not_enabled",
  "controls": [
    {
      "id": "sso_enabled",
      "display_name": "Single sign-on (SSO)",
      "section": "identity_access",
      "setting_name": "sso_enabled",
      "status": "passed",
      "rating": "passed",
      "current_value": "On",
      "desired_state": "On",
      "attestation": null
    }
  ]
}
```

The abridged example shows the nine fields of a control: `id`, `display_name`, `section`, `setting_name`, `status`, `rating`, `current_value`, `desired_state` and `attestation`. Of these, `rating` is the outcome and `status` explains it; the rating follows from the status. The two need not read alike, as the status `failed_check_accepted_risk` carries the rating `passed`.

Two conventions hold throughout the response. No field is ever omitted: when there is no value, the field appears with `null`, as `attestation` does above. Timestamps come with six fractional digits or with none, which makes string comparison unreliable, so parse them and compare them as times.